# Troubleshooting: a certificate is missing from the tunnel certificate list

**Applies to:** `GET /v1/tunnels/{tunnel_id}/certificates` (List Tunnel Certificates) in the Claude API's Tunnels API. That API is in research preview, requires `anthropic-beta: mcp-tunnels-2026-06-22`, and may change without a deprecation period.

**Symptom:** The request succeeds, but a certificate you expected is absent from the `data` array.

**Check 1: Was the certificate archived?** Archived certificates are filtered out unless you ask for them. The optional boolean query parameter `include_archived` defaults to false, so add `include_archived=true` to see them.

**Check 2: Did you read only the first page?** The default `limit` is 20 certificates per page. Because `data` holds its `BetaTunnelCertificate` objects in descending `created_at` order, older certificates sit toward the end and are the ones pushed onto later pages. Look at `next_page`, which is a string or null. A string means more results exist; pass it unchanged in the `page` query parameter of the next request. Null means the listing is complete.

**Check 3: Is the page large enough?** Setting `limit` higher reduces the number of requests, up to the maximum of 1000 per page. A tunnel with more certificates than that still needs cursor paging.

This request covers checks 1 and 3 together:

```bash
curl "https://api.anthropic.com/v1/tunnels/$TUNNEL_ID/certificates?include_archived=true&limit=1000" \
    -H 'anthropic-version: 2026-10-21' \
    -H 'anthropic-beta: mcp-tunnels-2026-06-22' \
    -H "Authorization: Bearer $ANTHROPIC_API_KEY"
```